A platform engineer wrote a setup command for her team's Claude Code plugin, and teammates keep pausing at a prompt that reads only "Database?" with two choices they cannot tell apart. The interactive-commands reference in the command-development skill (plugin-dev plugin, anthropics/claude-plugins-official) contrasts this kind of prompt with a good one for AskUserQuestion, the tool a command uses to gather user input.

It calls a question poor when the wording is too vague ("Database?"), the header is an unclear abbreviation ("DB"), and the options are not descriptive ("Option 1"). A good question is complete, has a clear header and describes each option:

```markdown
Question: "Which database should we use for this project?"
Header: "Database"
Options:
  - PostgreSQL (Relational, ACID compliant, best for complex queries)
  - MongoDB (Document store, flexible schema, best for rapid iteration)
  - Redis (In-memory, fast, best for caching and sessions)
```